**I added `organization_ids[]` to my parent-key request to narrow sign-ins to one org, and they vanished. What should I send instead?**

Drop the filter. In the Compliance API Activity Feed, sign-ins are recorded once for the parent organization and copied to linked organizations. A parent-organization key never returns those copies, and filtering by `organization_ids[]` doesn't unlock them. Leaving the filter out returns the original activities:

```bash
curl --fail-with-body -sS \
  "https://api.anthropic.com/v1/compliance/activities?limit=100" \
  -H "x-api-key: $ANTHROPIC_COMPLIANCE_ACCESS_KEY" \
  -H "anthropic-version: 2026-10-21"
```

If what you actually want is one organization's copies, make the request with a key restricted to that organization, because that is the key type that reads them.